**`error_code` in the Anthropic SDK**

`error_code` exposes the linked billing error code on an Anthropic SDK error. Linked billing is a Claude Platform OAuth beta feature for billing a customer's organization. Catch the class for the HTTP status, then read the code by your language's name for it:

| Language | Accessor |
| --- | --- |
| Python, Ruby | `error_code` |
| TypeScript | `errorCode` |
| C# | `ErrorCode` |
| Go | `ErrorCode()` |
| Java | `errorCode()` |
| PHP | `getErrorCode()` |

Outside Go, each class covers all errors with its status. Go uses `*anthropic.Error` for every status, so check its `StatusCode`.